Claude for PowerPoint may not show up right away after an IT administrator deploys it with the custom manifest XML file, the method used when the Office Store is disabled. The add-in can take up to 72 hours to appear for assigned users, and they may need to restart PowerPoint to see it. Users then find Claude in PowerPoint's Home ribbon and sign in with their Claude credentials on first use.